Gradial, an AI-native platform for enterprise marketing execution, deploys Claude both directly and through different cloud providers. Anthropic's case study says Claude's availability across AWS, Azure and GCP reinforced Gradial's decision to use it. Deploying on those three clouds lets Gradial meet compliance requirements for highly regulated customers in financial services and healthcare.